CMEK on the default workspace carries a warning for Legacy ZDR (legacy zero data retention) organizations on Claude Platform. Attaching a customer-managed encryption key there means data retention can't be turned off in the default workspace. No exception exists for requests from people who didn't choose a workspace; retention can't be turned off for those requests either.